`400 invalid_request_error` is what the Claude API returns when a Workload Identity Federation URL field fails validation. The fields concerned are `issuer_url`, `jwks.discovery_base` and `jwks.url`. The error message is prefixed with the name of the field at fault, as in this example:

```text
issuer_url: url must use https scheme
```

The text before the colon identifies the field, and the remainder states the constraint that the value broke.